**Tool running helpers and the tool runner in the Python SDK**

Tool running helpers were added to the Anthropic Python SDK in version 0.68.0, released on 2025-09-17. The SDK's tool runner was extended about four months later: version 0.76.0, released on 2026-01-13, added support for server-side tools. Versions from 0.68.0 through 0.75.0 include the helpers for running tools but came before the tool runner's server-side tool support.